**Confidential client credentials for a connector's authorization server**

A confidential client, when that is the type of the OAuth app used for sign-up with Claude from a connector (beta), adds a prerequisite: the developer's authorization server must be able to authenticate as the app. Options include a client secret and client assertions from AWS, Google Cloud, or Kubernetes. The developer then sets up the app's client authentication so that the authorization server is accepted too.